**sentry-autofix: what the quickstart does**

The sentry-autofix quickstart, titled "Sentry × Claude Managed Agents: fix production errors with a pull request", lives in `managed-agents/sentry-autofix` in the anthropics/claude-quickstarts repository. It turns a new Sentry error into a pull request. A session of Claude Managed Agents (agents that Anthropic runs with server-side sessions and sandboxed tools) reads the stack trace and the root cause analysis from Seer, Sentry's paid add-on, through the Sentry MCP server. The session then reproduces the bug with a failing test in a clone of your repository, fixes it, and opens the pull request.